An infrastructure engineer at a real-estate listings site manages encryption keys in AWS KMS. She wants the company's production Claude workspace to use one of those keys, and she wants the setup scripted in Python.

Customer-managed encryption keys (CMEK) cover this, and the Admin API calls such a key an external key. Setup has three steps in order: register, validate, attach. In SDK releases from August 26, 2026 on:

```python
key = client.beta.organization.external_keys.create(
    display_name="prod-key", geo="us",
    provider_config={"type": "aws", "kms_arn": "arn:aws:kms:..."},
)
client.beta.organization.external_keys.validate(key.id)
client.beta.organization.workspaces.update("wrkspc_...", external_key_id=key.id)
```

Registration takes a display name, a `geo` and a `provider_config` holding the KMS key's ARN. The returned `key.id` feeds the other two calls. Attaching is an update to the workspace, made by setting `external_key_id`. On Claude Platform on AWS the flow is not identical: the client differs and there is no validate step.